**Screening prompts before inference**

A Claude Enterprise organization that runs an AI security server can have it allow or deny prompts before inference begins. Governed prompts from Claude Code, Cowork, and claude.ai wait for the server's verdict. Each denial appears in the compliance Activity Feed, the server receives signed requests, and the organization can configure how failures are handled. This capability is called inference hooks, and it entered beta on August 5, 2026.